Files and repositories stay inside the customer's perimeter, and the customer's own security tooling, audit logging and network policies apply, when a Claude Managed Agent executes tools in an environment that the customer has configured. For compute-heavy work, the runtime image and compute sizing are also the customer's to set. Anthropic described these properties when it announced self-hosted sandboxes in public beta at Code w/ Claude London 2026.